# Review: an HR prompt setup for Claude

A team submitted this setup for a Claude project, the space whose files and instructions apply to every chat inside it.

```text
Project instructions: Help with HR questions. Advise on what to do.
First message: Write a first-week plan for the new engineer.
```

**Comment 1: bind answers to the files.** The instructions should tell Claude to answer only from the project's documents, to quote the section used along with its heading, and to state plainly when a topic isn't covered.

**Comment 2: name who is covered.** Ask Claude to say which employee group and location each answer applies to. Ask it also to preserve the policy's wording on entitlements, such as "may" and "up to."

**Comment 3: remove "Advise on what to do."** Replace it with "Do not recommend a decision about a person." Claude can draft the documents and prepare what a decision requires, but the HR team decides.

**Comment 4: the task is well chosen and the message is thin.** A first-week plan is familiar work, so quality is easy to assess. The message should add the audience and format (an editable doc for the hiring manager), the sources to use and cite, a list of assumptions, and an instruction to flag missing or unconfirmed items instead of filling them in.

**Comment 5: plan the evaluation.** Anthropic's AI Fluency course calls reading and judging a result discernment. Before the plan is used or shared, check dates, names, and systems against each cited file, confirm that the leave addendum fits the hire's location, compare an earlier plan, and raise "to confirm" items with the manager. Request corrections in the same chat.